**Q: We rolled out a bunch of skills across our company and I'd love to know which ones people actually use. Is there an API for that, or am I stuck asking around?**

There is. The Claude API has a Get Skill Usage endpoint that reports usage metrics per skill for your organization:

```http
GET /v1/organizations/analytics/skills
```

Results are sorted by skill name unless you ask for another order. They arrive in pages with cursor-based pagination, so each response's `next_page` value is what you send to fetch the next batch.

Two conditions apply. Your organization must be on a Claude Enterprise plan, since the endpoint is available only there, and the API key you call it with must have the `read:analytics` scope.